Mei's automated release-notes job runs without pausing, yet it never posts the notes to the team's chat service as the prompt requests. No approval request ever reached her.

Her job is a Claude Code cloud scheduled task (research preview) that relies on a connector, a claude.ai integration on her account. One possible cause is an organization setting. If the organization set a connector tool to `ask`, a scheduled task can run without that tool instead of waiting for approval, so Mei may never see a prompt. A run can also show as succeeded in this situation, because missing connector tools appear in the run's transcript and not on its history row.

Mei opens the run and reads the transcript. Since the task needs the posting tool, she asks an Owner of her organization to remove the `ask` restriction.